**Checking a marketplace plugin for Git LFS files**

When a plugin from a git marketplace misbehaves in Claude Desktop on 3P, you may need to learn whether any of its files live in Git Large File Storage (LFS), since those install as placeholders. The check takes place on the git host's website. Select the exact branch or commit that your organization uses, then read the repository's `.gitattributes` files, of which there can be several. The marker to search them for is `filter=lfs`.